`stop_reason` decides whether an async tools loop on the Claude Messages API continues. The loop proceeds on `tool_use` and `end_turn`. On any other value, it stops and leaves the response out of `messages`. One such value is `max_tokens`, which can cut a tool call short. An empty response stays out of `messages` too. In Python, inside the loop function:

```python
if response.stop_reason not in ("tool_use", "end_turn"):
    print(f"Claude stopped early: {response.stop_reason}")
    return
if response.content:
    messages.append({"role": "assistant", "content": response.content})
```